**Three signs that a tool definition could use samples**

Format-sensitive inputs are one sign, optional parameters are another, and nested objects are the third. When a tool that you define for the Claude API has any of these traits, consider attaching sample inputs to its definition. The samples form an array of objects, and none of them may break the tool's `input_schema`. For a weather tool whose schema requires `location`, a sample without `location` would be invalid. The field that carries the array is `input_examples`:

```json
{
  "input_examples": [{ "location": "San Francisco, CA", "unit": "fahrenheit" }]
}
```